**Computer use tool and browser use tool**

The computer use tool lets Claude take screenshots and control the mouse and keyboard in a desktop environment. The browser use tool lets Claude navigate, read, and interact with webpages in your own browser environment. Each is an Anthropic-schema client tool in the Claude API, so Anthropic publishes the schema and trains Claude on it, while your application runs every call and returns the `tool_result`.